**Q: How do I make Claude call one specific tool every time? I have a sentiment tool and I don't want Claude deciding for itself.**

In the Claude API, use the `tool_choice` parameter, which controls how Claude selects tools. Set `type` to `tool` and give the tool's name in `name`. The name is required with this type. In the Python SDK it looks like this:

```python
tool_choice={"type": "tool", "name": "print_sentiment_scores"}
```

Claude then always calls `print_sentiment_scores`. Check your model first, though. Claude Haiku 5.5 (`claude-haiku-5-5`) accepts forced `tool_choice`, while Claude Opus 5.5, Claude Sonnet 5.5 and Claude Fable 5.1 reject it with a 400 error. On those three models, use `{"type": "auto"}` with an explicit instruction naming the tool, add `"strict": true` to the tool definition, or use structured outputs (`output_config.format`).